The ThunderPhone connector lets Claude create an AI phone agent from a plain-language description. ThunderPhone is a voice AI platform for agents that handle real calls. Creation covers several choices: Claude can pick a voice for the agent, select the languages it uses, attach a knowledge base, and then deploy the agent.